**What an automatic shell command can touch in Claude Code**

Reading, changing and deleting files are all within reach of a shell command that Claude Code launches automatically at a lifecycle event, and the reach extends to everything the user's account has access to. The command holds the same permissions as the person running Claude Code. Such commands are called command hooks, and because of this power each one should be read through and tested before it goes into a configuration.